Getting an encrypted self-hosted Claude Managed Agents backup into a database on Kubernetes takes two steps, and a failed attempt is retried by correcting the cause, running `DROP DATABASE <database>_restored;`, and doing both again. Step one is `CREATE DATABASE <database>_restored OWNER <role>;`, issued by an administrator connected to the `postgres` database. Step two decrypts the dump with `age` and pipes it into the new database:

```bash
age -d -i cma-backup.agekey cma_server-<old-version>.dump.age \
  | PGSSLMODE=require pg_restore -d '<connection-string-for-restored-database>' --no-owner --exit-on-error
```

The loading tool is `pg_restore`, and its major version has to match that of the database server.